# Where should Claude Code put the result? A decision guide

Claude Code can leave work in your repository or publish it to claude.ai. The right request depends on what you are producing and who will use it.

**A spec, proposal, or plan write-up for colleagues.** Ask for a document. When the `claude.ai Claude Docs` connector is connected, a document meant for other people goes to Claude Docs rather than to an artifact page, and Claude hands you the link after drafting it.

**A document that lives with the code.** Nothing special is needed for something like a README, which Claude keeps as a file because it belongs in the codebase.

**A shareable document that you want as a file anyway.** State the format. Asking for `.docx`, or for a Markdown file in the repository, gets you a file where Claude would otherwise have chosen Claude Docs.

**A React component library that designs should draw on.** Use `/design-sync`. This command publishes the components in a React design system's repository to claude.ai as a Design System artifact, so that your designs are built from your real components. Type it at the Claude Code prompt inside that repository. A hint, such as the design system's name, is optional:

```text
/design-sync Acme DS
```

Plan time for the first run. In a repository that has never been synced, Claude has you confirm a name, creates a new artifact, and returns its link. Every component is verified on that first sync, which can take a few hours if the repository is large. Nobody else can see the new artifact until you share it.